**Why native scroll shows only one screen**

Scrolling with your terminal or entering tmux copy mode reveals nothing beyond the visible viewport while you're attached to a Claude Code background session, for example one opened from agent view (`claude agents`, a research preview). Earlier output is reached with the mouse wheel, `PgUp` and `PgDn`, and `Ctrl+O` switches to transcript mode. Since such a session lacks terminal scrollback to add its output to, Claude Code draws it in fullscreen mode, and the `tui` setting doesn't change that.